The Azure CLI appears among the prerequisites for Claude in Microsoft Foundry, marked as optional. Its purpose in this setup is to get Microsoft Entra ID tokens, which can be used to authenticate calls to Claude on Foundry. The command that does so is:

```bash
az account get-access-token
```

The Azure subscription, Foundry portal access and RBAC role are required, while this tool is not.